New hires at a retail chain keep picking the Claude.ai option at the login screen of Claude Desktop, although the company has set up its own provider. The help desk lead, Owen, has been emailing a note that says which button to click.

On a third-party (3P) deployment, the key `disableDeploymentModeChooser` removes the choice. It is labeled "Disable Claude.ai sign-in", is a boolean that defaults to false, and has existed since version 1.3834.0. When it is true, the option to sign in to Claude.ai is hidden and users see only the configured provider.

```json
{ "disableDeploymentModeChooser": true }
```

The key is not available in the Admin Console. Owen should also know that a newer key, `deploymentMode`, replaces it from version 4.16336.0, with `3p` standing in for `true`. Versions earlier than that do not read `deploymentMode`.